MAX_ROUNDS, WAVE and ESC_ROUND are settings that shape the rounds of the math-proof plugin's siege skill for Claude Code. MAX_ROUNDS caps how many rounds are spent on the problem. Each round, a judge writes self-contained questions, which the skill's steps call queries, and WAVE is the most it may write per round before round ESC_ROUND, the escalation round. Every query goes to a fresh worker, which sees only that question and the problem statement.